Not every value that a Model Context Protocol (MCP) server sends is supported by the Claude API. In the Anthropic TypeScript SDK, the outcome depends on the beta helper in use. Preparing a resource for upload with `mcpResourceToFile()` works whatever its MIME type is. Converting a resource with `mcpResourceToContent()`, or a prompt's messages with `mcpMessages()`, fails on values such as a resource link or an unsupported MIME type, and the exception raised is `UnsupportedMCPValueError`.